# How the commerce-agents reference agents return a refusal

The anthropics/commerce-agents repository holds a reference shopping agent and a reference merchant agent. Its Claude Code plugin, commerce-builder, includes a skill named commerce-trust-safety, which lists the rules those agents enforce in code, each with its module. One group of rules carries the heading "Refuse in the result, and keep the surface fixed". It covers how refusals are returned, how the tool list is set, and how the MCP servers bind.

## Three outcomes of a tool call

A gate is a check in code that a call has to pass. The shopping agent's cart gate, for instance, accepts a write only for product ids that the session's own catalog and order reads have returned, and update and remove also accept a line already in the cart.

A call that passes its gates and works returns its result. A call that a gate holds also returns a normal result, and that result names the gate responsible. `ToolOutcome.held` in `commerce_common/streaming.py` is the code for this case, and the host sees the hold as `status: blocked` on its `tool_result` event. A call that fails returns an error result. In none of these cases does the executor's `execute` raise an exception.

## A tool list set by configuration

The second half of the heading concerns which tools exist at all. In the reference agents the tool list is a function of the config. Web search appears only when `enable_web_search` is turned on, and that setting is off by default. The SDK runtimes allow-list the names of the registered tools, while the manifests enable tools one by one.